**No token travels in the post-consent redirect**

An administrator who grants Microsoft Graph consent for the Claude for Outlook add-in may wonder what gets passed along when Microsoft's permissions screen hands the browser onward. No token is sent at that point, and no authorization code either. Only the outcome of the consent is carried. The address on the receiving end of this redirect is `pivot.claude.ai`.